An IT administrator at a school inherits a Zoom chat bot that announces schedule changes. It works in the morning, and about an hour after start-up its credential is no longer good. She searches the saved response for something to renew it with and finds nothing.

Nothing is missing. The bot uses Zoom's Client Authorization flow, the `client_credentials` grant meant for chatbot message operations. The zoom-oauth skill, part of the partner-built Zoom plugin in anthropics/knowledge-work-plugins, states that these tokens expire after 1 hour and that there is no refresh flow. The token response shows `"expires_in": 3600` and contains no refresh token. The fix is for the app to request a new token with the same call it made the first time:

```bash
POST https://zoom.us/oauth/token?grant_type=client_credentials

Headers:
Authorization: Basic {Base64(ClientID:ClientSecret)}
```